Wanting a five-channel sample for a smoke test, a developer at a podcast network set the page size to 5 and was surprised to see every channel printed.

On lists in the Claude Tag API (beta; Claude Enterprise organizations only), `limit` (`Limit` in C# and Go) is the page size and not a total. It defaults to 20, and every list answers `400` to a value outside 1–100. The SDK's auto-paginating iterator and the `ant` CLI request more pages automatically, so the test has to stop by itself. In Python:

```python
client = anthropic.Anthropic()
channels = client.beta.organization.claude_tag.slack_channels.list(
    slack_workspace_id="T01ABCD2EFG", limit=5
)
for count, channel in enumerate(channels, start=1):
    print(channel.id)
    if count == 5:
        break
```

With cURL or the CLI's `--format raw`, nothing follows the cursor automatically, and the developer requests each page.